A PDF and a text document take the same route into a prompt once both have been uploaded through the Claude Files API. Each gets a block in the message's `content` array, and each block's `source` is `{ type: "file", file_id: ... }`. Only the ID differs between them. The block type for both is `document`. Below, `pdf` and `notes` are objects returned by `client.files.upload` in the TypeScript SDK (0.119.0 or later):

```typescript
{ type: "document", source: { type: "file", file_id: pdf.id } }

{ type: "document", source: { type: "file", file_id: notes.id } }
```